Samir keeps a static website at the top level of a thumb drive and starts Claude Code on his Mac from `/Volumes/USB`. He asks for a clean rebuild, and Claude proposes a short command that never names the drive:

```bash
rm -rf build
```

Claude Code stops it with a reason about a mounted drive path. The mounted drive prompt, which appears on macOS, Linux, and WSL for a recursive `rm` on listed drive paths, counts a relative target from the working directory. Here `build` resolves to `/Volumes/USB/build`, which matches the listed shape `/Volumes/<drive>/<name>`.

An allow rule for `rm` doesn't avoid this, and the outcome is a prompt or a denial depending on the permission mode. Samir can approve the prompt, or turn it off by setting `CLAUDE_CODE_DISABLE_MOUNTED_DRIVE_RM_PROMPT=1` in the shell he starts Claude Code from.